# Decision guide: planning a job for the Message Batches API

The Message Batches API lets you submit many Claude Messages requests together, have them processed asynchronously and pay 50% less. The answers below draw on the Claude Cookbook tutorial of October 8, 2024, which uses `client.beta.messages.batches` in the Anthropic Python SDK and sets its model to `claude-sonnet-5-5`.

**My requests have different shapes. Do they need separate batches?**
No. One batch in the tutorial held a simple question, an image analysis, a request with a system prompt and a multi-turn conversation, and each of the four returned `succeeded`.

**How do I tell mixed responses apart?**
Give every request a `custom_id`, a label that comes back on its result together with that result's type:

```python
{
    "custom_id": "system-prompt",
    "params": {
        "model": "claude-sonnet-5-5",
        "max_tokens": 1024,
        "system": "You are a helpful science teacher.",
        "messages": [{"role": "user", "content": "Explain gravity to a 5-year-old."}],
    },
}
```

**Can I plan around a fixed completion time?**
Do not. The mixed batch was created at 00:23:58 UTC and ended at 00:24:27 UTC, roughly 29 seconds later, after six polls reported `in_progress`. The figure describes one example run and is not a promise, so poll the batch's status instead of scheduling around it.

**Which timestamp shows when the batch expires?**
Read `expires_at` on the retrieved batch. In the tutorial's output it was exactly 24 hours later than `created_at`: 2024-10-09 00:23:58 UTC for a batch created 2024-10-08 00:23:58 UTC.